The v2 MCP client runtime, the only one in Claude Code v2.1.323 or later, negotiates the Model Context Protocol revision with servers. Outside compatibility mode (the mode you get with `MCP_SDK_GENERATION=v1`), Claude Code asks HTTP, stdio, and claude.ai connector servers whether they support revision 2026-07-28 and uses it with those that do. Other servers connect with the handshake from before that revision. Anthropic can keep a specific server on the earlier handshake, or off its notification stream, with a feature flag that Claude Code fetches.